Research and improvements are among the purposes for which Anthropic may use what a person says in a research interview. The permitted use is not limited to the answers, since it extends to the participant's account information too. This holds for people who completed a session on or after March 23, 2026 with Anthropic Interviewer, the survey tool available on the Claude Free, Pro and Max plans.